**The rule `mcp__github__create_pull_request(repo:acme-private*)`**

This Claude Code deny rule targets the `create_pull_request` tool on an MCP server that you named `github`. It blocks a call whenever the tool's `repo` parameter starts with `acme-private`, since the trailing `*` is a wildcard for whatever follows that prefix. The rule goes in a settings file under `permissions.deny`, where parameter rules for MCP tools require Claude Code v2.1.352 or later.

```json
{
  "permissions": {
    "deny": ["mcp__github__create_pull_request(repo:acme-private*)"]
  }
}
```